One shared settings object seemed tidy to the developer of a hotel front-desk assistant, which uses both a booking website and a desktop key-card program. She also planned to swap the approval function at each shift change.

Neither plan matches the toolset classes, which are in beta in Anthropic's Python and TypeScript SDKs. The computer class takes three constructor options: `configs`, `confirm`, and `tool_configs` (TypeScript: `toolConfigs`). The browser class takes those three plus `url_policy` (`urlPolicy`), `file_policy` (`filePolicy`), and the state report, which is the `_browser_state` method in Python and the `browserState` option in TypeScript.

Options are also fixed on both classes once an instance is constructed. She should keep the browser-only options out of the desktop instance's settings and choose each instance's `confirm` callable when she builds it.